`local-agent-mode-sessions/` is the folder where Claude Desktop on third-party (3P) keeps the conversation history of the Claude tab, inside the application-data directory. Each session has one `local_<uuid>.json` file and one working directory. The history is scoped by two values: the random device identifier in the `ant-did` file and the organization ID. It is not scoped by who is signed in to the app.